Seven mistakes can derail Claude when it helps a small business owner decide what to promote. Five concern reading the business: treating correlation as causation, overlooking slow-selling products with high margins, applying seasonal benchmarks from the wrong niche, judging "what's selling" without the composite picture, and forgetting inventory limits. Two concern connected tools: an incomplete QuickBooks business profile at first use and PayPal rate limits on repeated calls. Anthropic lists all seven in the gotchas reference of the content-strategy skill, part of its Small Business plugin in the GitHub repository anthropics/knowledge-work-plugins.